A founder doing her own sales pastes a list of people she met at a conference. Some rows have a full name and a company domain, while others hold just an email address or a LinkedIn profile link. She wants to know which of the newcomers can be researched.

In List Mode, the Common Room plugin's prospect skill has Claude look up new people as `ProspectorContact` records by `fullName` and `companyDomain`, when a row has both. Common Room's Prospector can't be searched by email or LinkedIn URL alone, so Claude labels those rows "not looked up". Rows that are searched but not found are kept and labeled too. The founder ends up with her whole list intact, able to tell which people were found, which weren't, and which couldn't be searched.